A construction reporting tool produces some site notes on disk and others in memory. Its developer writes the in-memory ones to temporary files before sending them to the Claude API, assuming that an upload must begin from a path.

That detour can go. File upload parameters in the Anthropic Python SDK accept three forms: a `PathLike` object such as `pathlib.Path`, a tuple of `(filename, content, content_type)`, or a `BinaryIO` file-like object. The tuple suits bytes already held in memory, and the path suits notes saved on disk:

```python
from pathlib import Path
from anthropic import Anthropic

client = Anthropic()

client.files.upload(file=Path("/path/to/file"))

client.files.upload(file=("file.txt", b"my bytes", "text/plain"))
```

When the tool holds an open binary file-like object, that object can be passed as `file` too. All three cases use the same `client.files.upload()` method.